Looking at a reply in his Python notebook, a data analyst is unsure which piece is meant for his colleagues to read and which piece is meant for his program. He had asked Claude for the time, with a clock function described in the request's `tools` parameter.

The reply is a multi-block assistant message from Claude's Messages API, and it typically contains two kinds of block with different audiences. The text block is human-readable text explaining what Claude is doing, for example "I can help you find out the current time. Let me find that information for you". The ToolUse block is a set of instructions for his code, stating which tool to call and what parameters to use.

His colleagues can read the text block. His program acts on the ToolUse block by running the function it names with the parameters it supplies.